The Batch API and prompt cache reads are the two discounts on the base price of Claude Opus 4.5, which is $5 / MTok (per million tokens) for input and $25 / MTok for output. Batch requests cost 50% less on both input and output. A cache read costs $0.50 / MTok on this model. Cache writes go the other way and exceed base input: $6.25 / MTok for the 5-minute cache and $10 / MTok for the 1-hour cache.